**One sample payload for three ways of creating a Workspace**

Across the direct Claude API, Claude Platform on AWS and Google Cloud (Anthropic managed), the sample requests that add a Workspace differ in URL and authentication but share one JSON payload. It holds `name`, `display_color` (`"#6C5BB9"`), `external_key_id` (an `ekey_` ID), `tags` (`{"env": "prod", "team": "platform"}`) and `user_profile_id` (a `uprof_` ID). The `external_key_id` field is write-once and needs customer-managed encryption keys (CMEK) enabled for the organization; an AWS KMS key on Claude Platform on AWS is given by its ARN. All three samples call Create Workspace, `POST /v1/organizations/workspaces`.